Starting a web task in Claude Cowork on a computer and then steering it from a phone with Claude Mobile, or from Claude on the web, is possible on one condition: Claude Desktop has to remain open and online. A Cowork session runs in the cloud, which might suggest the desktop app can be closed, but the browser doing the clicking and typing is housed in that app. That component is the Cowork built-in browser, and Claude can't use it from any device once the desktop app is closed or offline.